While testing the help page of a community theatre's ticket site, a volunteer webmaster wants some signal in the browser console when a visitor's chat engagement begins.

Zoom Virtual Agent's web SDK has an event for this, shown in the Campaign-First example of the Zoom plugin in anthropics/knowledge-work-plugins. The event is called `engagement_started`, and code subscribes to it by passing the event name and a callback to `window.zoomCampaignSdk.on`. In the example, the subscription is made inside the `zoomCampaignSdk:ready` handler, right after `show()` has been called:

```javascript
window.addEventListener('zoomCampaignSdk:ready', () => {
  window.zoomCampaignSdk.show();
  window.zoomCampaignSdk.on('engagement_started', () => {
    console.log('engagement started');
  });
});
```

Two different mechanisms are at work here. The ready event is heard through `window.addEventListener`, whereas `engagement_started` is heard through the SDK object's own `on` method. The example's callback simply logs "engagement started", which gives the webmaster the console signal he wanted.